Two workspaces in the same organization can send API traffic while only one of them is covered by the access Anthropic approved. Coverage depends on whether the sending workspace satisfies the requirements. This is how programs work in the Claude Console: Anthropic issues a program to the organization, yet it applies solely to API traffic originating in qualifying workspaces.